A QA team has a bot that clicks through a desktop accounting program, operating it the way a tester would. The bot was built on Claude Sonnet 5 with the tool type `computer_20251124`. The team runs it on the Claude API, keeps a second deployment on Google Cloud, and plans to upgrade both to Claude Sonnet 5.5.

Changing only the model ID will not be enough. `computer_20251124` is an earlier version of the computer use tool, and Claude Sonnet 5.5 (`claude-sonnet-5-5`) doesn't accept it on two platforms:

- the Claude API
- Claude Models on Google Cloud (Google managed)

Both of the team's deployments fall under this restriction, so moving the bot from one to the other is no workaround. Their upgrade plan has to include taking `computer_20251124` out of the requests sent to Claude Sonnet 5.5 on either platform.